A platform engineer at a logistics company has a bucket in her organization's own cloud account and wants to register it with the Claude API. She also wants to know whether that call will confirm that the bucket is set up correctly.

The call she needs is Create External Storage, one of the Claude API's beta organization endpoints:

```
POST /v1/organizations/external_storage
```

It registers a bucket that lives in the organization's own cloud account. Registering does not check the bucket. The new External Storage is saved with the status `pending_configuration`, and verification happens when it is activated. A successful create therefore tells her only that the bucket is registered. To have it verified and made available, she follows up with `POST /v1/organizations/external_storage/{external_storage_id}/activate`.